**The observing members: `screenshot`, `zoom`, `cursor_position`**

`screenshot`, `zoom` and `cursor_position` are the member tools (single actions) of `computer_toolset_20260801` that report on the screen in Claude API computer use. Your application runs each call and returns the result.

| Member | Input | Result |
| --- | --- | --- |
| `screenshot` | `{}` | Image of the full display |
| `zoom` | `region`: `[x0, y0, x1, y1]` | Image of that area alone |
| `cursor_position` | `{}` | The cursor's `[x, y]`, as text |

In `region`, the first pair of numbers is the top-left corner and the second pair is the bottom-right corner.